**Q: Our Primary Owner applied the HIPAA configuration this morning. Do people who already have Claude Code open need to restart, or does it just kick in?**

A restart isn't required, but it is faster. After the HIPAA configuration is applied to your Claude Enterprise organization, a running Claude Code session that's in use picks it up within about an hour, with no restart.

Restarting removes the wait, because Claude Code fetches the configuration right away when it starts again. Quit any running session, open a terminal, and run:

```bash
claude
```

This is the first step when you confirm the configuration on a managed computer. After the restart, enter `/status` and check that the **Status** tab lists `HIPAA` on the `Organization configuration` line.